**Q: What obligations does triage-nda consider reasonable for the party receiving confidential information, and what goes too far?**

The triage-nda skill in Anthropic's Legal plugin screens four points about an NDA's receiving party. The standard of care should be reasonable care, or at least the same care the party gives its own confidential information. Use should be limited to the stated purpose. Disclosure should be limited to those with a need to know who are bound by similar obligations. The last point is that there should be no onerous obligations, meaning requirements that are impractical. The skill gives two examples of those: encrypting all communications and maintaining physical logs.